**Per-user write grants on the remote Microsoft 365 connector**

A per-user write grant is consent that Microsoft Entra records for a single user of the remote Microsoft 365 connector in Claude Desktop on 3P, in place of consent for the whole tenant. Each grant covers exactly one user and can't target a group. Administrators therefore use a script to change who has write actions: they create a grant when a user gains write actions, and delete it with Microsoft Graph or PowerShell when the user loses them.